**Do MCP tool calls cost more or less in a batch?**

Neither. A Model Context Protocol (MCP) tool call made while Claude processes a message batch is priced the same as one made in an ordinary Messages API request. Batching also requires no separate MCP client for remote servers reachable by URL. The beta MCP connector works there through the same request parameter used in the Messages API: a request sent to the Message Batches API can include `mcp_servers`.